**Q: I just changed an org plugin from available to required. How long until Claude Desktop users see it?**

The change applies at the next sync. For a plugin in the system-wide `org-plugins/` directory of Claude Desktop on 3P, an edit to `installationPreference` in `.claude-plugin/plugin.json` takes effect when a sync runs, and that happens at two moments: when Claude Desktop launches, and when a session starts.

A user who already has the app open therefore gets the new behavior by starting a session, without having to relaunch. The directory exists on each device, so the edited manifest has to reach that device first through your MDM or software-distribution tool. The same timing holds for any switch among `"available"`, `"auto_install"`, and `"required"`.